**What values belong in the role dropdown of my internal provisioning form?**

*The form calls the Admin API to invite people to Claude Enterprise and to change roles later. I was going to list everything, from regular user up to owner.*

List two: `user` and `managed`. The Admin API assigns no other role in a Claude Enterprise organization, and the limit is identical for creating an invite and for updating an existing member's role. Leave out owner and membership admin. These administrative roles are assigned in claude.ai organization settings, so point requesters there.

Your form should also skip members who already hold an administrative role, because the API can neither modify nor remove them. If your identity provider manages roles (advanced SSO or advanced SCIM provisioning), role updates return 400.